A florist finds a review that she believes breaks the review site's rules, and she asks Claude whether it can be taken down. She is hoping for a firm yes.

The review-reputation skill in Anthropic's Small Business plugin tells Claude not to promise that. When a review breaks platform rules, Claude is to explain the removal path to the owner honestly, and that explanation includes the fact that most removal requests are declined, according to the skill's gotchas file. The florist learns how a removal request works without being led to expect that the review will come down. The instruction belongs to the skill's guidance against arguing with reviewers in public, which limits a public reply to one factual correction and a real contact route, in under 60 words.